**Giving `SessionEnd` hooks longer to finish**

Five seconds is the default wait between the end of a session and the force-kill of a Claude process that hasn't exited cleanly, on a Claude Code self-hosted runner (the process that runs cloud sessions on your hosts, public beta on Team and Enterprise plans). When that child process has `SessionEnd` hooks that take longer, extend the wait. The flag for it is `--session-stop-grace-sec <n>`, in seconds. The environment form counts milliseconds, so a 20-second wait looks like this:

```
SELF_HOSTED_RUNNER_SESSION_STOP_GRACE_MS=20000
```